A status line built on the Claude Messages API will sometimes have nothing new to show, and sometimes the comment arrives in a text block, not a thinking block. Both outcomes are possible with a model such as `claude-opus-5-5`, even when the request correctly sends `thinking-display-updates-2026-08-18` and sets `thinking.display` to `"updates"`. The rendering code has to cope with the missing note and with the text remark. The notes in question are progress updates, a beta feature in which Claude describes its findings and next step between tool calls.